**Rebuilding Field monitor's `agent.md` from an empty file (Claude Managed Agents)**

Typing out the Field monitor agent by hand is a quick way to learn the file format that this Claude Managed Agents quickstart uses. The file has configuration in YAML frontmatter at the top and instructions in Markdown underneath.

**Step 1: identify the agent.** Open the frontmatter with `---`, then add `name` and `description`.

**Step 2: choose the model.** Nest `id: claude-opus-5-6` and `effort: low` under `model`.

**Step 3: declare Notion.** The agent writes its digest to Notion, so `mcp_servers` gets one entry with `name: notion`, `type: url` and the URL `https://mcp.notion.com/mcp`.

**Step 4: list the tools.** Add `agent_toolset_20260401`, then an `mcp_toolset` whose `mcp_server_name` repeats the server name from step 3.

**Step 5: add `metadata` and close the block.** The finished frontmatter looks like this:

```yaml
---
name: Field monitor
description: Scans software blogs for a topic and writes a weekly what-changed brief.
model:
  id: claude-opus-5-6
  effort: low
mcp_servers:
  - name: notion
    type: url
    url: https://mcp.notion.com/mcp
tools:
  - type: agent_toolset_20260401
  - type: mcp_toolset
    mcp_server_name: notion
metadata:
  template: field-monitor
---
```

**Step 6: write the instructions.** The Markdown body follows the closing `---`. The template's body contains five numbered tasks and ends with a paragraph on what to keep and what to drop:

```markdown
Be ruthless about signal. A paper that restates a known result with a new benchmark is noise. A blog post that says "we shipped this in prod and here's what broke" is signal.
```

That closing rule defines its standard with a pair of examples, one to discard and one to report.